**Can I look up model info from the beta namespace of the Anthropic Python SDK?**

You can, through `client.beta.models`, which has two methods. To get a single model, call `client.beta.models.retrieve(model_id)`. It sends GET /v1/models/{model_id} and returns a `BetaModelInfo`. To get the list, call `client.beta.models.list(**params)`, which sends GET /v1/models and returns `SyncPage[BetaModelInfo]`, a page of those same objects.

```python
models = client.beta.models.list()
model = client.beta.models.retrieve(model_id)
```

In the snippet, `client` is the SDK client and `model_id` is the ID of the model you want. The endpoint paths have no beta segment. The beta part shows up in the Python namespace and in the `Beta` prefix of the return type.